**Q: I found an `mcp_tool_listing` block in an assistant response. Is it just debug info I can strip before resending history?**

It has a real use, so keep it. In the Claude beta Messages API, that content block (`type: "mcp_tool_listing"`) holds the list of tools an MCP server returned while the earlier response was being produced. It has two fields besides `type`: `mcp_server_name`, matching the name declared in `mcp_servers`, and `tools`, the server's tools exactly as the response listed them.

If you return the assistant message unmodified, with the block still in it, the API reuses that listing for the `mcp_toolset` configured for the same server rather than requesting the list from the MCP server a second time.